**Run-by-run keep-alive cost with constant pauses**

Keep-alive sessions, which refresh the 5-minute prompt cache with extra Claude API requests, were compared by Anthropic with the same run's 1-hour cache session on Claude Sonnet 5.5, with a pause before every turn. At 6 minutes keep-alive cost from about the same to 10% more. At 20 minutes the range was about the same to 16% more, and at 45 minutes 64% to 80% more. The samples are small: three sessions per cell, and two for the 6-minute result.